**How to build a batch moderation prompt for Claude in Python**

Batch moderation with the Claude API puts many user messages into one prompt so that Claude can report which ones violate a policy. The prompt needs numbered messages, a list of unsafe categories, a reply format and closing notes.

1. Join the unsafe categories, the kinds of content that the policy forbids, with one category per line.
2. Wrap every message in an XML-like `<message>` tag whose ID is its index from `enumerate`.
3. Put the messages inside `<messages>` tags and the categories inside `<categories>` tags.
4. Specify a JSON-only reply whose `violations` list gives an `id`, `categories` and an `explanation` for each violating message.
5. Finish with three notes: check every message, choose any number of violations that reasonably apply, and leave out markdown formatting and code fences.

```python
unsafe_category_str = "\n".join(unsafe_categories)
messages_str = "\n".join(
    [f"<message id={idx}>{msg}</message>" for idx, msg in enumerate(messages)]
)

assessment_prompt = f"""Determine the messages to moderate, based on the unsafe categories outlined below.

Messages:
<messages>
{messages_str}
</messages>

Unsafe Categories:
<categories>
{unsafe_category_str}
</categories>

Respond with ONLY a JSON object, using the format below:
{{
  "violations": [
    {{
      "id": <message id>,
      "categories": [list of violated categories],
      "explanation": <Explanation of why there's a violation>
    }}
  ]
}}

Important Notes:
- Remember to analyze every message for a violation.
- Select any number of violations that reasonably apply.
- Do not include markdown formatting or code fences in your response."""
```

The braces are doubled because the prompt is a Python f-string; Claude sees single braces. Since the IDs come from list positions, an `id` in the reply points straight back to the message at that position in the batch.